**Q: The person we're letting go is a salaried, exempt shift supervisor in Colorado, and that title sounds like management to me. Can't the termination-review skill in Anthropic's employment-legal plugin skip the misclassification warning?**

No. The skill tells Claude not to suppress the exempt misclassification flag because a title "looks managerial". Its reasoning is that the whole premise of a misclassification claim is that titles lie.

When the flag fires, Claude is instructed to state the approximate exempt salary threshold for the state, tagged `[model knowledge — verify]`. The case is then routed, before termination, to another skill in the plugin:

```
/employment-legal:wage-hour-qa
```

That skill handles the actual duties-and-salary test of whether the employee is properly classified as exempt.